Users of Samuel's PHP dashboard complained that agent output showed up in big lumps, and that the newest entries sat at the end of long lists. His app uses Claude Managed Agents through an SDK release from May 2026.

Version 0.34.0 of the Anthropic PHP SDK (2026-06-30) addressed both complaints. It added Managed Agents event delta streaming, where a delta is an incremental piece of an event, and reverse pagination. The release also added agent overrides, vault credential injection scoping, and webhook events for agents and deployments.

A second batch followed in version 0.38.0 (2026-07-22): Managed Agents model effort, initial session events and threads delta streaming. Samuel needs 0.34.0 for event deltas and reverse pagination. If the dashboard shows threads and he wants deltas there too, he needs 0.38.0 or later.